**What a gentle reminder keeps and what it leaves out**

The invoice-chase skill in Anthropic's Small Business plugin (repository anthropics/knowledge-work-plugins) comes with a reference file named "Gentle Reminder — Good Customer Example." Its fictional customer has an overdue invoice but settled every earlier one on time. That scenario receives the score `good-payer`, and the tone paired with it is Gentle. After a sample email, the file lists four reasons under the heading "Why this works," and they can be read as a comparison between what the reminder does and what it avoids.

| Aspect | What the reminder does | What it avoids |
|---|---|---|
| Opening | Assumes an oversight | Accusation |
| Payment possibly in transit | Gives an easy out ("if it's already on its way") | |
| Request | Makes a single call to action, one payment link | Any second call to action |
| Length | Stays short | A lecture or a policy statement |

The first two rows concern the customer's standing. Someone who paid on time in 5 of 5 prior invoices, as the sample customer did, is addressed as a person who overlooked a bill, and is told to disregard the note if payment has already been sent.

The last two rows concern the shape of the message. A call to action is the step the reader is asked to take, and the sample offers exactly one link, for paying the invoice online. On length, the file's own wording is terse: "Short. No lecture, no policy statement."

All four reasons are the file's explanation of its own sample email, which was written for a `good-payer` customer in the Gentle tone.